A server-diagnostics agent uses thinking and runs a dozen checks in a row: disk, memory, logs and so on. Its developer worries that each returned check result arrives as a new user turn and so wipes out the savings on everything sent earlier.

For Claude API prompt caching combined with thinking, that worry doesn't apply: the cache remains valid when user messages supply only tool results. The agent passes back each assistant turn, including its thinking block (Claude's reasoning) and `tool_use` block, then sends a user message containing just the `tool_result`.

Other user content follows a model-specific rule. Claude Opus 4.5 and later Opus models, Claude Sonnet 4.6 and later Sonnet models, Claude Haiku 5.5, and all Claude Fable and Claude Mythos models keep the cache valid by default when ordinary text is added. On other models that text invalidates the cache and strips earlier thinking blocks.